**What are the "4Ds" in Claude Academy's student AI course?**

The 4Ds are the four competencies of the AI Fluency Framework, which is also called the 4D Framework. Claude Academy teaches it in the AI Fluency for Students course as the foundation of AI fluency. The four are Delegation, Description, Discernment and Diligence. Delegation involves problem awareness, platform awareness and task delegation. Description concerns how you communicate with an AI, Discernment is critical evaluation, and Diligence keeps your AI use responsible, transparent and accountable. The course treats them as a set, because the four work together to create genuine AI Fluency.